**I'm copying values from an earlier Claude Enterprise MCP tunnel install into a new Argo CD Application, and they contain `setup.skip: true`. Leave it?**

Change it to `false` for the first sync. Values belong under `helm.valuesObject` in the `source` block. This excerpt shows Argo CD 3.1 or later with the **Your own CA** option:

```yaml
source:
  repoURL: oci://us-docker.pkg.dev/anthropic-public-registry/charts/tunnel
  path: .
  targetRevision: <chart-digest>
  helm:
    valuesObject:
      certificates:
        caSecret: tunnel-ca
      setup:
        skip: false
```

If you created the certificate authority (CA) yourself under **Your own CA**, set `setup.skip: true` once the first sync is done, and sync a second time. Otherwise, later runs of the setup component on Argo CD can give running pods a certificate that the tunnel doesn't trust. Continue when the pods are Ready.